**Founder emails: what the deal-sourcing skill asks for and what it rules out**

The `deal-sourcing` skill, in the private-equity plugin of Anthropic's anthropics/financial-services repository, sets rules for the cold emails that Claude drafts to founders and CEOs of companies a private equity firm wants to approach. Most rules pair a preferred practice with one to avoid.

| Element | Asked for | Ruled out |
|---|---|---|
| Subject line | Short and specific, referencing the company or sector | "Investment Opportunity" |
| Tone | Professional but warm | Overly formal writing |
| Length | 4-6 sentences at most | Anything longer |
| Content | The company's specific product, recent news or market position | Generic templates |
| Attachments | None on first touch | Files attached to the first email |
| Call to action (CTA) | Clear but low-pressure | An unclear or high-pressure request |

The skill gives reasons for two of these. The length cap exists because founders are busy, and the tone rule rests on the skill's view that founders respond better to genuine, concise outreach.

Within those few sentences, the body has four parts in order. It opens with a brief intro of the sender and the firm. It then says why this company caught the sender's attention, citing something specific about product, market position or growth. Next it states what the firm is looking for, which the skill frames as "partnership, not just a transaction". It ends on a soft ask: "Would you be open to a brief conversation?"

The finished draft goes into Gmail if Gmail is available. Otherwise it is output as text for the user to copy.